**Where do Cowork's shell commands actually run on our Windows laptops? Do users have to install a sandbox or something first?**

In Claude Desktop for Claude for Government on Windows, Cowork (the agentic workspace in Claude Desktop) executes the shell commands Claude issues inside a dedicated virtual machine. Claude Desktop manages that virtual machine itself, one on each device, so users have nothing to install for it. Advanced file analysis in Chat relies on the very same virtual machine, which means the two features share the same device prerequisites. Your job as an administrator is to make sure every device is able to start it, which involves items such as the Virtual Machine Platform Windows feature and hardware virtualization in firmware.